Tom built the project that his communications office shared in Claude for Government Web for drafting press releases. His colleagues have moved to the desktop app and want those drafting instructions back, and he would rather not retype them.

Claude Desktop connected to Claude for Government has no shared projects, so the instructions are turned into a skill, a reusable lesson that teaches Claude one task. The person who created the project makes the skill, which means the job is Tom's.

He first imports the project into Claude Desktop, accepts its instructions, and makes its files readable. The docs page Replace shared projects gives those steps, along with a prompt for the conversion. Tom then opens the project, pastes that prompt into the message box, attaches any files that his teammates added to the project, and sends it.